**What reasons did LexisNexis actually give for picking Claude 2 on Bedrock for legal work?**

Jeff Reihl, Executive Vice President & Chief Technology Officer at LexisNexis Legal & Professional, gave them in Anthropic's August 23, 2023 announcement. He said it is important to understand AI's capabilities and limitations, and "to work with partners that deliver data security and provide best-in-class training of large language models." He then named three needs specific to the field: "Legal use cases also require high-quality technical analysis, long context windows for processing detailed documents, and fast outputs." Those points, Reihl said, were why LexisNexis had chosen Claude 2 on Amazon Bedrock as an important part of its AI strategy.